IP Author, the patent search and analysis plugin in the Claude marketplace, has seven tools whose names begin with `application_`. In the alphabetical order of the listing, they are:

```
application_citations
application_claim_evolution
application_document_body
application_filewrapper
application_precedents
application_response_arguments
application_spec
```

The listing separately says that the plugin lets users inspect application file wrappers, claims, citations, specifications and response arguments.